**No email yet about my connector sign-up review. Where does the result arrive?**

**Answer:** Anthropic doesn't email it. For the **Continue with Claude** dialog box in the signing in with Claude beta, open your OAuth app's **Settings** tab in the Claude Console and read the **Sign-up with Claude** column in the connector's row under **Connectors**. It shows one of four statuses:

- **Test link only:** The dialog box shows up on the test page and nowhere else.
- **In review:** Anthropic is reviewing the connector.
- **Live:** Your users get the dialog box within about 2 hours. Test from your listing as soon as it appears.
- **Not approved:** Anthropic support can tell you why, and you can request the review again.